Managing email subscribers from Claude calls for tools that add, read, change and remove them. For adding and changing there are `add_subscriber` and `update_subscriber`. Lookups go through `get_subscriber`, `list_subscribers`, `get_subscriber_activity` and `get_subscriber_count`, while `delete_subscriber` and `forget_subscriber` complete the subscriber set. One further tool, `get_single_import`, deals with imports. All nine belong to the MailerLite plugin in the Claude marketplace.